# FAQ: status codes and message paths for Claude Messages API async tools

**When does a request count as using async tools?**
Any one of three things is enough. The request has the wait tool (the tool named `wait` that async tools rely on), a running result (a `tool_result` that sets `status: "running"`), or a late result (a `tool_result` that follows an earlier result of the same call). A request whose `tools` lack the wait tool still uses async tools when its `messages` hold a running or late result.

**Did Claude see my request before it failed?**
No, when the failure is one of the async tool errors such as a missing or unavailable wait tool. These are 400 responses of type `invalid_request_error`, and the Messages API returns them before it calls Claude.

**What is the dotted text at the start of the message?**
It is the path of the block or field at fault. Positions count from zero, so `messages.2.content.0` identifies the first content block of the third message. Most messages begin this way, but not all, so a log parser has to tolerate a message with no path.

**Can the status be something other than 400?**
Yes. On a message thread, a request that sends a result can also get a 404 error, `thread_not_found`. A handler for such requests needs to expect both codes.

**Why did my batched request show `errored` and no 400?**
Batch processing doesn't support async tools. Inside a batch, a request that has the wait tool, or a `tool_result` block with a `status` field, finishes with an `errored` result. The remedy is to send that request outside a batch.